`ZoomVideoSDKLiveStreamParams` is a live streaming struct in the Zoom Video SDK for Windows. It has three fields, all of type `const zchar_t*`. The `streamUrl` field holds the RTMP URL, `streamKey` holds the stream key, and `broadcastUrl` holds the broadcast URL. The definition below is the one given in the Windows API reference of the Zoom plugin in anthropics/knowledge-work-plugins.

```cpp
struct ZoomVideoSDKLiveStreamParams {
    const zchar_t* streamUrl;           // RTMP URL
    const zchar_t* streamKey;           // Stream key
    const zchar_t* broadcastUrl;        // Broadcast URL
};
```